One click on a welcome screen, followed by no re-authentication until an administrator rotates a key in the managed profile, is the user experience of one Amazon Bedrock approach in Claude Desktop on 3P. It suits a proof of concept or a single team, gives no per-user CloudTrail identity, and isn't recommended for broad rollout. That approach is the bearer token, set with `inferenceBedrockBearerToken`.